**Writing type definitions around the Anthropic Python SDK. What goes into a Messages call, and which fields come out?**

A basic call passes `model`, `max_tokens` and `messages`:

```python
import anthropic

message = anthropic.Anthropic().messages.create(
    model="claude-opus-5-6",
    max_tokens=1024,
    messages=[{"role": "user", "content": "Hello, Claude"}],
)
print(message)
```

Type the request's `content` as either a string or an array of blocks, since the Claude Messages API accepts both. The reply has `type` `message` and `role` `assistant`. Its `content` is an array of blocks, such as `{"type": "text", "text": "Hello!"}`. It also carries a `stop_reason`, for example `end_turn`, and token counts in `usage.input_tokens` and `usage.output_tokens`.